A configuration file reviewed during a code audit might hold either of these strings:

```
anthropic.claude-fable-5
global.anthropic.claude-fable-5
```

The prefix reveals where the request is headed. A leading `global.anthropic.` marks the ID for Amazon Bedrock (bedrock-runtime), whereas `anthropic.` alone marks the ID for Amazon Bedrock. In both cases the model being selected is Anthropic's legacy model Claude Fable 5.